Claude for M365 can work across Office apps. Each of those apps runs in its own process, yet they all share the same CPU and memory on the computer. Office starts to monitor add-in memory when the device passes 80% memory use. For a task that spans apps, ask Claude to finish in one app before it moves to the next.